**Retrying when output doesn't match the schema on Opus 5.6 and Sonnet 5.6**

Code that requests structured outputs from Opus 5.6 or Sonnet 5.6 can handle a schema mismatch by trying again. On January 5, 2027, Claude Code 2.1.359 made that retry part of the code for those two models. The change was an improvement to the structured outputs guidance in Claude Code's `/claude-api` skill.